**Q: I assumed a company as big as T-Mobile would use AI as a way to hand more engineering to outside vendors. Is that what happened when it adopted Claude?**

A: No, the reported direction was the opposite. Anthropic's December 17, 2026 article on how T-Mobile uses Claude said the carrier was bringing more engineering in-house while modernizing its technology. T-Mobile, which according to the article serves more than 140 million customers, was asking Claude to help its own teams with four kinds of software work: designing, building, testing, and improving. The article presented these as parallel efforts, with T-Mobile investing in its technology, its engineering talent, and AI-powered capabilities together.